Board-game publishers hire a localization studio that automates two jobs. Claude Code updates rulebook files in each publisher's repository, and Claude Managed Agents sessions research terminology. The studio wants Anthropic to see which publisher each request serves.

User profiles do this: one per end customer, each with an opaque `uprof_` ID, so a safety restriction or ban can apply to that profile instead of the whole organization. The two jobs get different treatment.

For Claude Code, and equally for the Claude Agent SDK, the studio adds `anthropic-user-profile-id` as a custom header with the publisher's ID. If that traffic runs on Amazon Bedrock, the studio contacts its account team instead.

Claude Managed Agents sessions ignore the header, so the research usage is attributed to no publisher. Serving end customers with Managed Agents is something to raise with the account team.